**An old tutorial talks about "putting words in Claude's mouth". What is that good for, and is there anything odd about the output?**

That technique is a prefill: text that you write in an `assistant` message placed last in `messages`. It sets how Claude's response starts, for instance in a fixed format or without a preamble. The Claude Messages API accepts it only on Claude 4.5 and earlier models that aren't retired on your platform. Other models return a 400 error.

The odd part is that the response holds only the continuation. With the prefill `The answer is (` and a `text` value of `C`, your code joins them to get `The answer is (C`.

On the models that accept it, a prefill also causes a 400 error if it ends with whitespace or the request sets `output_config.format`.